Inviting a member counts as a sensitive action in a Claude Console organization, and since January 7, 2027 an API key cannot perform sensitive actions by default. A developer choosing a credential for this kind of request should therefore pass over the API key. The credential that Anthropic directed developers to use in its place is the access token.